Saying yes is only half the job when a custom tool call in Claude Managed Agents needs approval. Custom tools execute on the client, so after recording the approval the client must run the tool and report what it produced. For an `agent.custom_tool_use` event with `evaluated_permission` set to `"ask"`, that means two events in a fixed order: `user.tool_confirmation` carrying `result: "allow"`, followed by `user.custom_tool_result`. You write `approvedByUser` and `callTool` in this TypeScript sketch:

```typescript
const approved = await approvedByUser(event.name, event.input);
await client.beta.sessions.events.send(session.id, {
  events: [{ type: "user.tool_confirmation", tool_use_id: event.id, result: approved ? "allow" : "deny" }],
});
if (approved) {
  const text = await callTool(event.name, event.input);
  await client.beta.sessions.events.send(session.id, {
    events: [{ type: "user.custom_tool_result", custom_tool_use_id: event.id, content: [{ type: "text", text }] }],
  });
}
```